**Q: I'm new to this. I just installed Claude from the Google Workspace Marketplace, but my spreadsheet's Extensions menu doesn't list it. Did the install fail?**

Probably not. Extensions only appear in files opened after the install, so start by reloading the spreadsheet. The same applies to Google Docs and Slides files, since Claude for Google Workspace (in beta) covers all three apps.

If Claude is still missing after the reload, check that you are signed in to Google with the account Claude was installed for. Then ask your Google Workspace admin to confirm that Claude is installed or allowlisted for you.

To find the menu item quickly, press Alt+/ (Option+/ on Mac) and type "Claude". Also check the file type: Claude won't appear in an Excel, Word, or PowerPoint file until you convert it to Google's format.